Forgotten subscriptions often leave a trail in email, in the form of receipts and recurring payment confirmations. Collecting those messages gives a person a view of what they currently pay for and points to services they meant to cancel. Claude in Chrome, the Claude browser extension, can pick these emails out as it goes through a Gmail inbox, so the search can be added as a follow-up request to a promotional email cleanup.